To check whether a retrieval augmented generation (RAG) system built on Claude gives right final answers, one model can write the answers while another grades them against references. Claude 3 Haiku did the writing and Claude 3.5 Sonnet did the grading in a recorded run of 100 questions, where each Generated Answer was set against a reference Correct Answer. That procedure is the end-to-end evaluation of the Claude Cookbook guide "Retrieval augmented generation", dated July 2, 2024. Anyone who repeats it on current models should expect different absolute scores.